With `allowed_inference_geos`, a Claude Platform workspace is restricted to a list of inference geos, the geographies where model inference may run (`"global"` or `"us"`). Each request's `inference_geo` value is checked against the list, and the API returns a 400 error for a value that is not on it. The list is edited in the Claude Console or through the Admin API. On Claude Models on Google Cloud (Anthropic managed) it is read-only, and every workspace allows all geos.